**Set up organizations**, when paired with **You're approved** on the decision page for Enterprise Frontier Safeguards (EFS, beta), leaves one benefit within reach. Your company can't take the EFS terms, but where Legacy zero data retention (Legacy ZDR) applies, the data retention exemption is still obtainable in the Finish setup step. That exemption allows supported Covered Models, the models that require data retention, to be used under Legacy ZDR. To pursue EFS itself, click **Contact support** in the Verification Portal.